**Why older PHP SDK code may need `null` and camel-cased properties**

PHP code that relies on the `omittable` flag type, or on class property names that are not camel-cased, predates two breaking changes in the Anthropic PHP SDK. From 2026-01-30 the SDK used plain `null` in place of `omittable`, and it applied camel casing to every class property. Version 0.5.0 is the release that made both switches.